**Q: Our legal team handles a steady queue of incoming asks from the rest of the company. Which tools in the LinkSquares plugin for Claude relate to that kind of work?**

Look at the four tools that are named for legal requests: `list_legal_requests`, `show_legal_request`, `legal_request_action` and `legal_request_comment`. They make up four of the 14 tools on the LinkSquares page of the Claude marketplace. The names point to listing requests, showing a request, taking an action on one and commenting on one. They line up with the listing's description of the plugin, which mentions automating legal intake and says that users can manage legal requests directly from Claude.